**Briefing for a product lead: what adopting Claude Platform OAuth commits us to**

*The request.* Sales reports that many of our analytics customers already use Claude, and some would like the Claude usage in our product billed to their own organization. Claude Platform OAuth addresses that. With it, people use their Claude account to approve what a product asks for.

*What it powers.* Linked billing has a customer's Claude organization pay for the Claude usage in our product. Signing in with Claude lets users create an account with us and log in using their Claude account, with no new password. Either goal is a reason to adopt the service when users are already on Claude.

*What it doesn't touch.* Our current features call Claude with our own organization's credentials. That arrangement needs no OAuth app, so if we drop both goals above, there is nothing to register.

*What engineering must supply.* Linked billing asks two things of us as the developer. One is an OAuth app, which is our product's registration with Anthropic. The other is an identity provider that issues tokens to our back end.

*Maturity.* The service is prerelease software. Anthropic can change its endpoints, parameters, and behavior while the beta runs, and it might not be suitable for production use. Our schedule should leave room for rework.

*Terms.* Anthropic provides it as a Beta Service under our agreement with Anthropic (the Commercial Terms of Service is one example of such an agreement) along with the Service Specific Terms.

*Recommendation.* Confirm that the demand is real, then scope an integration with a test customer before promising dates.